**Q: What is "Sealed Safety Data", who touches it in our S3 bucket, and where would those calls show up?**

It's the data that Anthropic's systems put in your bucket when you use customer-owned storage, which Enterprise Frontier Safeguards on Claude Platform lets you bring. Those systems write Sealed Safety Data to the bucket and then read it back to run automated safety monitoring, the fully automated check of prompts and responses for misuse. Owning the storage therefore doesn't remove Anthropic's systems from it: expect both writes and reads.

For an Amazon S3 bucket, AWS CloudTrail is the place to look, since Anthropic documents its calls in those terms. Automated monitoring doesn't generate `anthropic_access` events in Access Transparency.